**Selecting a passage without dragging**

To grab a stretch of conversation text without dragging the mouse, click its start, hold `Shift`, and click its end. If your terminal doesn't select anything that way, start from a double-clicked word, grow the selection using `Shift` plus the arrow keys, then copy it with `Ctrl+C`. A double-click alone picks a URL, file path, or word, a triple-click picks the whole line, and dragging works too. These are the selection gestures of fullscreen rendering, the research preview renderer in the Claude Code CLI.